**Two pairs of interactive connectors in Claude, compared**

Among the interactive connectors that Anthropic announced for Claude on January 26, 2026, two deal with data analysis and two with running projects. An interactive connector is a tool that opens inside a Claude conversation through MCP Apps, an extension to the Model Context Protocol. The descriptions below follow Anthropic's own account of each tool.

*Data: Amplitude and Hex*

| | Amplitude | Hex |
|---|---|---|
| What the user does first | Builds analytics charts | Asks data questions |
| What follows | Explores trends and adjusts parameters interactively | Gets answers with interactive charts, tables and citations |

Both involve charts. With Amplitude, the user builds the chart and then works with it, with the stated aim of uncovering hidden insights. With Hex, the starting point is a question, and the charts arrive as part of an answer that also carries tables and citations.

*Projects: Asana and monday.com*

| | Asana | monday.com |
|---|---|---|
| Main work | Turns chats into projects, tasks and timelines | Manages work, runs projects, updates boards |
| Also described | Builds and updates project timelines | Smartly assigns tasks and visualizes progress with insights |

Anthropic's Asana description centers on the chat as raw material: a conversation becomes work that a team can see and execute in Asana. The monday.com description mentions boards, task assignment and progress views, and it does not mention timelines.